**Why a project disappears from Compliance API results**

A project can vanish from a Claude Enterprise organization's Compliance API results, together with its files, after a user deletes it in claude.ai. That is the behavior of the new projects experience (`is_coordinated` is `true`), and the deletion also takes the project's sessions. User deletion of a classic project (`is_coordinated` is `false`) leaves a visible record instead: the project remains in the list and carries a value in `deleted_at`.